A developer at a travel agency wants her assistant to jot down things like a client's preferred format for itineraries. She assumes note-taking calls for some special mechanism beyond the tools she already knows how to write.

The guided demo in Anthropic's Agent SDK workshop does it with ordinary tools. On the Claude Agent SDK for Python, its memory tools follow the standard `@tool` decorator pattern and are bundled in an MCP server. Two lines wire them in, using the demo's own `make_memory_server()` function:

```python
mcp_servers["memory"] = make_memory_server()
allowed_tools.extend(["mcp__memory__save_memory", "mcp__memory__list_memories"])
```

The first line registers the server under the name `memory`, and the second adds its two tools to the allowlist. The agent can then call `save_memory(category, note)` to persist something. In the demo, injecting saved notes into later sessions is a separate job, handled by a `UserPromptSubmit` hook.